**For Cowork's telemetry content capture, our dashboard lumps `[]` and null together as "off". A colleague says that's wrong. Who's right?**

Your colleague. In the Claude Compliance API activity `org_cowork_otlp_settings_updated`, which logs updates to Cowork's OpenTelemetry export settings, `new_otlp_content_capture` holds the organization's content-capture settings after the change and `previous_otlp_content_capture` holds them before it. Each is a sorted list of category names.

An empty list means content capture is explicitly turned off. Null means something else: the settings are not set, or this update did not modify them. An update that touched only the export protocol would leave both content-capture fields null, so a dashboard showing "off" for that record could be misreporting a setting that is still in place.